**`<data_sample>` tags in Text to SQL prompts**

`<data_sample>` tags are the example format that the Claude Cookbook guide "Text to SQL with Claude" (September 23, 2024) shows for adding real rows to a prompt. The guide suggests that including a few rows of actual data for each relevant table, on top of the database schema, can help Claude generate better queries. A header row lists the column names, and values are separated by pipes:

```
<data_sample>
Sample data for employees table:
id | name | age | department_id | salary | hire_date
1 | John Doe | 35 | 2 | 75000.0 | 2020-01-15
2 | Jane Smith | 28 | 3 | 65000.0 | 2021-03-01
</data_sample>
```